# Five wrong assumptions about plugin marketplaces in Claude Enterprise

The Plugins API, available to Claude Enterprise organizations with an Enterprise Admin API key, reads marketplaces and sets an organization marketplace's default installation setting, the organization-wide value that plugins inherit when they have none of their own. Each assumption below is incorrect.

**"An empty marketplace has no ID I can get at."** `GET /v1/organizations/plugin_marketplaces` gives the ID before any plugin is there, ready for an upload or for filtering the plugin list. Only the library marketplace waits: it is listed after something is first created in it, in claude.ai or through the API.

**"The default covers only plugins that exist today."** After `POST /v1/organizations/plugin_marketplaces/{marketplace_id}` (scope `write:plugins`), later additions report the default as their `organization_installation_preference` too. Plugins holding their own organization-wide setting are the ones it does not cover.

**"Any marketplace accepts a default."** Organization-owned ones do, whether `manual` or synchronized. A member's personal marketplace answers `403`.

**"I can clear the default afterward, or change other fields in the same call."** The call updates one field, `default_installation_preference`, which must be present and cannot go back to `null`. In Python:

```python
client = anthropic.Anthropic()

client.organization.plugin_marketplaces.update(
    "marketplace_01VbNcMxZaSdFgHjKlQwErTy",
    default_installation_preference="available",
)
```

**"Plugin timestamps and events will show which plugins were affected."** The change is recorded once, as `marketplace_updated`. No per-plugin events appear, and every plugin's `updated_at` stays as it was. Repeating the current value changes nothing, apart from one case: a marketplace that never had a default displays `not_available` without holding a setting, so writing `not_available` to it the first time is a real change.